Primary text in Anthropic's brand palette is set in `#141413`, the color called Dark, which also fills dark backgrounds. Text sitting on dark uses `#faf9f5`, called Light, which doubles as the light background color. Subtle backgrounds take `#e8e6dc` (Light Gray), and secondary elements take `#b0aea5` (Mid Gray). These four make up the "Main Colors" list in the brand-guidelines skill, found in the GitHub repository anthropics/skills.